# Code review: a team launch script for Claude Code

The script under review starts Claude Code for a team running version 2.1.327 (November 17, 2026).

```bash
#!/bin/bash
# TODO: we want host names in our OpenTelemetry data
claude --disallowedTools "Bash(pnpm dlx *"
```

**Comment 1: the rule is cut short.** The entry lacks its closing parenthesis and should read `Bash(pnpm dlx *)`. Claude Code 2.1.326 (November 16, 2026) added a startup warning for entries that don't look like a complete rule, and it covers three flags: `--allowedTools`, `--disallowedTools` and `--tools`. Please fix the entry, then launch once and confirm that no such warning appears.

**Comment 2: check the hidden notices too.** Not every startup notice is visible. While testing, press Ctrl+O, which 2.1.326 added to show the hidden ones.

**Comment 3: the TODO has an answer.** Version 2.1.326 introduced `OTEL_RESOURCE_INCLUDE_HOST`. It adds `host.name` and `host.id` to the OpenTelemetry resource attributes. Because it is off by default, the script as written does not include them through this option.

**Comment 4: know which credential is active.** The description says some teammates have both an API key and an Anthropic profile set. Ask them to read the warning that Claude Code shows in that situation. As of 2.1.327 it states which of the two is in use and how to switch to the profile.

Corrected command:

```bash
claude --disallowedTools "Bash(pnpm dlx *)"
```